To stay under its request ceilings, an amusement park's tooling team sorts calls into two queues by HTTP verb and by instinct: anything that sends content goes in the slow queue. Marketplace checks landed there too.

The Plugins API for Claude Enterprise draws the line by operation. These are writes, limited to 60 per minute for the organization:

- creating a plugin or a version
- changing the served version (the one members get)
- deleting
- setting or removing an installation setting
- updating a marketplace

Reads, limited to 300 per minute, are every `GET` endpoint plus marketplace validation. So `validate_repository` and `validate_archive` belong with the reads, although they carry a request body. The team moves them and adds a third counter, because validation also has its own limit of 10 requests per minute across both endpoints.